Where does the tunnel's proxy learn its port, its domain and the location of its TLS files? In the local Docker Compose quickstart for MCP tunnels, a research preview on Claude Platform that lets Claude reach a private MCP server, one YAML file answers all three. The proxy listens on port 8080, reads its server certificate from `/data/tls.crt` and its key from `/data/tls.key`, and serves a domain that looks like `abcd1234.tunnel.anthropic.com`. A `routes` map completes the file, which is saved as `config/mcp-proxy.yaml`.

```yaml
listen_addr: ":8080"
tunnel_domain: abcd1234.tunnel.anthropic.com
tls:
  cert_file: /data/tls.crt
  key_file: /data/tls.key
routes:
  echo: http://hello-mcp:9000
```